# Briefing: How Vendor Bills Move Through inbox-manager

**Subject.** The inbox-manager skill in Anthropic's Small Business plugin (anthropics/knowledge-work-plugins), and the instructions it gives Claude for bills that arrive by email.

**Recognition.** A bill requests money that has not yet moved, shown by an invoice number, due date, amount owed or payment instructions. A receipt records money already paid and is normally handled and filed. Reversing the two leaves a bill archived until it is past due.

**Destination.** Vendor bills, invoices, statements and any receipt over the owner's threshold are handed to `ap-processor`. Its job is to pull out line items, code them, stage the entry and propose a payment run; the run is approved separately.

**When the owner pasted the email.** In pasted mode Claude has text but no file. It passes along the full text exactly as supplied and says outright that the attachment is not there.

**When `ap-processor` is missing.** Claude names the absent skill and holds on to the item. It must neither drop the bill nor pretend it was handled. The skill's sample wording keeps the bills in the "needs you" bucket:

```
2 vendor bills came in (Ferguson USD 1,847, Sid Harvey USD 612). ap-processor isn't
installed, so I've left them in "needs you" with the due dates pulled out.
```

From there the owner chooses between installing the skill and dealing with the bills by hand, and nothing is lost in either case.